**So at Doctolib an AI agent fixes every bug on its own?**

Not quite: it proposes a fix for every bug identified, but only some proposals go in. Anthropic's case study reports that half of those fixes were accepted and merged by the team that owns the affected product. The proposals come from Doctolib's own remote coding agents, which are built on Claude Code and powered by Claude Opus 5.5. At the time of the case study, these agents accounted for 10% of all pull requests at Doctolib.